Google Cloud hosts multiple Anthropic models, and Anthropic's Shopify case study says this helps keep Sidekick, Shopify's AI-enabled commerce assistant, available 24/7. The case study also credits the pairing of Claude with Google Cloud's infrastructure for delivering multi-step analysis while maintaining the sub-second response times that natural conversation needs. At the time of the case study, Sidekick used Claude Sonnet 4.5.